`created_at`, a field of the `BetaClaudeCodeRBACGroupManagedSettings` object in the Claude API, records when the settings document that an RBAC Group uses was first stored. It is a string in RFC 3339 format. The time can be earlier than the moment the group received its Claude Code managed settings, and it changes if the group gets a different document. The object comes from the Claude Code Managed Settings API, a beta for Claude Enterprise organizations only.